**Q: A colleague told me Anthropic suggests having an LLM rewrite small abandoned libraries rather than keep depending on them. Is that accurate?**

Yes. Anthropic calls the practice "AI vendoring" in its article "Preparing your security program for AI-accelerated offense." It concerns small dependencies that score poorly on the OpenSSF Scorecard, perhaps because they aren't actively maintained. The Scorecard automatically scores dependencies on signals like branch protection, fuzzing coverage, signed releases and maintainer activity. Anthropic advises that you shouldn't continue to rely on those poorly scoring packages. Instead, it says to consider having a large language model (LLM) write its own code to reimplement the functionality you actually use.